**Rate resolution order in `quote-build`**

`quote-build` in Claude for Manufacturing resolves labor, burden and margin rates in a fixed order, never asking in the run or inventing them:

1. `MFG_LABOR_RATE`, `MFG_BURDEN_RATE`, `MFG_MARGIN_RULES`, checked by name and never printed.
2. A confirmed rate in the `## Plant rates` file (`### Commercial rates` in an older profile), priced with no label.
3. A placeholder rate there, priced and labelled.
4. Nothing found: the lines that rate feeds are blocked by name, and the rest is still produced.

When a variable wins, a stored value for the same rate is never printed, only named as also held.